**Calling the Claude API locally with no key in the environment**

A developer can have both SDK code and terminal commands authenticate to the Claude API without exporting an API key. A single browser sign-in produces credentials that the Claude SDK and Anthropic's `ant` CLI pick up on their own. This holds as long as the `ANTHROPIC_API_KEY` variable is unset, since setting it stops the automatic use of those credentials. The command that opens the browser is:

```bash
ant auth login
```